Eval pass rate, elapsed time and token usage are the three figures an Agent Skill author can track through a standardized assessment built on their own evals. It suits two moments: after a model update, and during work on the skill itself. The author keeps both the tests and the outcomes, with local storage, a dashboard integration or a CI (continuous integration) system as options. In Anthropic's skill-creator, this assessment is called benchmark mode.